A newly hired planner for a small Maryland town has four questions about an empty lot: what money could pay for a project, what the land allows, what earlier plans intended, and who lives nearby. Maryland Community Compass, the state's free neighborhood development platform that can be added to Claude, has four areas of capability that line up with them. Find Funding covers federal, state, and philanthropic programs. Site Feasibility evaluates individual parcels across federal, state, and local datasets and includes zoning ordinance text. Community Plans holds published comprehensive, small-area, and neighborhood plans that can be searched. Neighborhood Insights supplies metrics at the census-tract level, with state and county medians for comparison. The planner can take each question to the matching area.